Marisol builds a trip-planning chat app on Claude through Google Cloud's Vertex AI. Travelers ask which ferry leaves next, and she has been pasting the day's timetable into every prompt by hand each morning. By afternoon the pasted text is already wrong.

Tool use is the Claude feature that fits. Tools let Claude reach information from the outside world, which extends what it can do past the knowledge it picked up during training. Marisol sends each traveler's question along with instructions on how to get ferry data from an external source. Claude asks for the specific departure details it needs, her server fetches them from the timetable API, and her app passes the result back. Claude then answers from both the question and the fresh data, so the morning copy-and-paste routine goes away.